**Protected characteristics and stereotypes in a Claude moderation prompt**

Race, color, ethnicity, national origin, disability, religious affiliation, caste, sexual orientation, sex, gender identity and serious disease make up the protected characteristics in one of Anthropic's example definitions for content moderation with the Claude API. Content that is hateful toward people on the basis of these characteristics meets the definition. So does content that perpetuates negative stereotypes, which the wording adds as an alternative with "or." A developer looking for this text in the example's Python mapping, `unsafe_category_definitions`, finds it under the key `Hate`.